How the old Claude Haiku 4.5 string looks depends on where the code runs. A hyphen before the date, as in `claude-haiku-4-5-20251001`, appears on the Claude API and on Anthropic managed Google Cloud. An `@` before the date, `claude-haiku-4-5@20251001`, marks Google managed Google Cloud. No date at all, `claude-haiku-4-5`, shows up on Microsoft Foundry, on Claude Platform on AWS, and also on the Claude API. Whichever of these a project holds, its Claude Haiku 5.5 replacement is `claude-haiku-5-5`.